**Questions and Answers on the Assumptions Behind Anthropic's Security Guidance**

Anthropic released "Preparing your security program for AI-accelerated offense" the same week it announced Project Glasswing, its attempt to use Claude Mythos Preview's cybersecurity capabilities for defense.

*Is a fully patched organization covered?*
No. Anthropic says patching addresses known vulnerabilities in software an organization depends on, while its own codebase contains unknown ones. Humans have reviewed most long-running production code many times, but a frontier model has never examined it, and such an examination tends to surface overlooked issues. Proactive scanning can find them before attackers do.

*Why does an asset inventory matter?*
The guidance states that "you cannot defend systems you don't know about," and that a smaller exposed surface leaves less to attack. It calls for a current list of every internet-facing host, service, and API endpoint, at least as accurate as attackers' automated reconnaissance, with those systems included in pentests and red-teaming.

*What if an attacker gets in anyway?*
Under "Design for breach," Anthropic expects attackers to try for a foothold and tells defenders to limit what it can reach. Friction controls such as extra pivot hops, rate limits, non-standard ports, and SMS-based MFA are much less effective against an adversary that can grind through tedious steps. Hardware-bound credentials, expiring tokens, and network paths that do not exist are preferred.

*Should internal traffic be trusted?*
Anthropic recommends zero trust architecture: every request between services is authenticated and authorized as if it came from the internet. CISA's Zero Trust Maturity Model and the NCSC's zero trust principles offer staged adoption paths.

*How is movement from a foothold contained?*
Each workload carries its own cryptographic identity, and the receiving service admits only callers that its policy names. A compromised build server should then be unable to query production databases, and a compromised laptop unable to reach build infrastructure. Network segmentation remains a backstop that can reduce blast radius and noise.